**Q: If a cleanup step removes a worktree and my Agent SDK app later resumes the Claude Code session that used it, the resume will fail, right?**

It won't. In the Agent SDK and non-interactive `claude -p` runs, a removed git worktree produces a notice on stderr, not an error: `Notice: the worktree <path> for this session no longer exists...`, or the variant reading `was partly removed...`. Claude Code prints it and continues the session without worktree isolation, as an interactive resume does when the directory is gone. Only `Error:` messages stop a non-interactive resume, so watch for the notice if your app depends on edits staying in a separate copy of the files.